Two bugs plague a solar-installation estimator's notification handler. Every message falls into the default branch of its switch, and looking up the session with the message's `id` finds nothing.

Both come from reading the wrong level of a Claude Managed Agents webhook payload (beta). Every event has this shape:

```json
{
  "type": "event",
  "id": "whe_9d5c1f7e...",
  "created_at": "2026-03-18T14:05:22Z",
  "data": {
    "type": "session.status_idled",
    "id": "sesn_01XYZ...",
    "organization_id": "8a3d2f1e-...",
    "workspace_id": "c7b0e4d9-..."
  }
}
```

The top-level `type` is just `"event"`, so the value to switch on is `data.type`. The top-level `id` (`whe_...`) identifies the event itself and is the key for discarding retries. The resource to fetch is named by `data.id`, here a session (`sesn_...`). `data.organization_id` and `data.workspace_id` sit beside it, and `created_at` records when the event occurred.